A `BaseModel` class in the Claude Ruby SDK can't be placed directly inside a Message Batch request, and the same restriction applies to a `BaseTool` class. Each request passed to `client.messages.batches.create` has a `params` hash, and `params` takes neither kind of class. Write the tool or schema as a hash. If the class already exists, call `.to_json_schema` on it to get its schema. Here `InvoiceSummary` stands for such a class in your own code:

```ruby
schema = InvoiceSummary.to_json_schema
```